# Launch review: a promptable offering with EFS

A team submitted this plan for a promptable offering that serves Claude to its own customers (end customers) with Enterprise Frontier Safeguards (EFS). User profiles are the IDs that each request is attributed to. Reviewer comments follow each item.

**Plan: run customer traffic in the organization our engineers already use.**
Change this. All end customers should be served from an external organization, held apart from the one used internally. When you add a non-promptable offering later, it can live in that same external organization alongside the promptable one.

**Plan: expand to Amazon Bedrock and Claude Models on Google Cloud (Google managed), reusing the external organization.**
These two cases work differently. On Amazon Bedrock, end customers are served from a separate account. On Claude Models on Google Cloud (Google managed), they are served from a separate project. As with the external organization, both kinds of offering may share that account or project.

**Plan: create one user profile per end customer.**
Mostly right. One profile for each end customer is the rule for promptable offerings, but an end customer that serves Claude to its own customers takes two. Add a question to onboarding so that you know which case applies.

**Plan: issue every end customer a fresh user profile weekly.**
Remove this job. An end customer's user profile shouldn't change in the first place. Should a change become necessary, it must not happen more than once in any 30-day period, which a weekly schedule would break by its second run.